The cold-start-interview skill of Anthropic's commercial-legal plugin (anthropics/claude-for-legal) begins by checking the team practice profile, a CLAUDE.md file holding the plugin config. If the profile is already populated and `--redo` was not passed, the skill tells Claude to ask first, opening with "Looks like you're already set up. Want to re-run the interview?" and warning that the file will be overwritten. Runs with `--redo` interview the user again and show a diff before overwriting.

```
/commercial-legal:cold-start-interview --redo
```